Building a virtual book club, Hannah has a server that issues tokens and a page where readers type their names, and she needs to know what to hand Zoom to get someone into the room. The Zoom Video SDK for Web does this with one call, which the Zoom plugin's video-sdk skill documents:

```javascript
await client.join(topic, signature, userName, password);
```

The first argument, `topic`, is the session name, and it must match the `tpc` value inside the JWT. The second, `signature`, is that JWT itself: the Video SDK token supplied by her server. `userName` is the display name for the user, and `password` is an optional session password. Because of the matching rule, Hannah's server and her page have to agree on the session name; if she joins `'my-session'`, the token's `tpc` must hold that same name.